**After renewing the `ant` CLI token, do I bounce the Ruby process? And what if the renewal itself complains?**

Leave the process running. An application built on the Anthropic Ruby SDK reads the new token on its next request to the Claude API, so a restart is unnecessary once the token stored by `ant auth login` has been renewed with:

```bash
ant auth print-credentials --access-token > /dev/null
```

The SDK never performs that renewal itself, which is why you run the command. If it prints a warning that it couldn't renew the token, sign in again:

```bash
ant auth login
```